The development container for an insurance-claims photo sorter loads `ANTHROPIC_API_KEY` at startup. A Go developer adds an admin token to the same environment, runs her program to register an Amazon S3 bucket, and wonders why the token seems to be ignored.

With both variables present, the Go SDK sends the API key. The `ant` CLI and the other Anthropic SDKs behave the same way. Her requests are for customer-owned storage, the Enterprise Frontier Safeguards feature (in beta) that keeps a workspace's Sealed Safety Data in your own bucket, and they need an access token with the `org:admin` scope from an account with the admin role.

Set one variable and remove the other before running the program:

```bash
export ANTHROPIC_AUTH_TOKEN="<org:admin access token>"
unset ANTHROPIC_API_KEY
```

The token is short-lived, so fetch a new one after a 401 error.